The `model` key in Claude Code's `settings.json` chooses the model that sessions start on, and the value `"claude-sonnet-5"` starts every session on Sonnet 5. The `modelSettings` key holds options for individual models, keyed by model name. Sonnet 5's default effort level is `high`; setting its `effortLevel` to `"xhigh"` runs it above that default.

```json
{
  "model": "claude-sonnet-5",
  "modelSettings": {
    "claude-sonnet-5": { "effortLevel": "xhigh" }
  }
}
```